**Where can I find working code for the Anthropic SDK in my language?**

*I'm new to the Claude API and learn best from programs I can actually run. Is there an official set somewhere?*

Yes. Every Anthropic SDK repository on GitHub has an `examples/` directory containing runnable programs. There are repositories for Python, TypeScript, Java, Go, Ruby, C#, PHP and Rust, all under the `anthropics` organization. The Go one is `https://github.com/anthropics/anthropic-sdk-go` and the Ruby one is `https://github.com/anthropics/anthropic-sdk-ruby`, for instance. Open the repository for your language and look in `examples/`. Those programs are written against that particular SDK, so they show the exact syntax you need in that language.